To lower its bill, a ticket-resale marketplace wants to move its listing classifier from Claude Opus 5 to Claude Opus 5.6, which costs less per token. The classifier uses the Messages API with two habits: reasoning is switched off for speed, and the model is required to call a labeling tool on every request.

Neither habit survives the move. On Claude Opus 5.6 you can't disable thinking, and you can't force a tool call. The developer omits `thinking` or sets its type to `"adaptive"`, and lowers the effort level to get less thinking. For tools, the `tool_choice` type must be `auto` (the default) or `none`, so the prompt asks for the labeling call. Breaking either rule can return a 400 error.

The default effort is also lower than on Claude Opus 5. These are only some of the changes; the Claude Opus 5 migration checklist has the rest.